# Decision guide: what each browser tool needs to find its object

Browser tools in the Claude platform's beta Messages API identify what they act on in different ways. The questions below lead to the right field for three of them.

**Is the action a double left-click?** The `double_click` tool takes a `BetaBrowserClickTarget`, the type that says where to act. Two choices are open:

- Choose `BetaBrowserCoordinateTarget`, with `type: "coordinate"`, to name a point in the viewport. Its unit is viewport pixels, in the same frame as a full-viewport screenshot. The number `x` runs from the left edge and the number `y` from the top edge, and neither can be below 0.
- Choose `BetaBrowserRefTarget`, with `type: "ref"`, to name a page element by reference.

**Is the action attaching files to a file-input element?** Then the tool is `file_upload`, and no choice of target exists. Its input, `BetaBrowserFileUploadInput`, must point at an element reference, not at a coordinate. The input also needs at least one of `paths` or `document_ids` to say which file or files become the element's value.

**Is the action closing a tab?** The `close_tab` tool has no `target` field. `BetaBrowserCloseTabInput` holds a single string, `tab_id`, and that tab is the one closed.

**Can `tab_id` be left out?** For `double_click` and `file_upload` it is optional and defaults to the active tab. In `BetaBrowserCloseTabInput` it is not marked optional.

| Tool | How it locates its object |
|---|---|
| `double_click` | Coordinate or element reference |
| `file_upload` | Element reference only |
| `close_tab` | `tab_id` |